**Q: What if none of Claude's multiple-choice options fit what my user wants? I'm building on the Claude Agent SDK and don't want people stuck.**

Add your own escape hatch in the UI. The options Claude supplies in an `AskUserQuestion` call won't always cover what users have in mind, so your app can display an extra "Other" choice after Claude's options and let it accept text input.

When the user fills it in, send what they typed as the answer value, never the literal word "Other". If the question is "How should I format the output?" and the user types "one table", the `answers` object your `canUseTool` callback returns maps that question text to `"one table"`. Put this text in `answers`, not in the separate `response` field, which is for general replies.